Effort is a parameter that sets how much intelligence a Claude model gives up in return for speed and cost savings. Several Claude models support it. Adjusting effort often produces a better outcome than moving to a different model. The recommended procedure on Claude Platform has two steps: begin at the recommended effort level for the model in use, then change the level according to evals, meaning tests run on the application's own use case.